**Q: My team wants to point Claude Code at our Microsoft Foundry deployment, which is hosted on Azure. I heard that option is missing some features. Do I need to switch them off by hand first?**

You don't. Claude Code detects a Foundry deployment that is hosted on Azure and automatically adapts its feature set to that hosting option.

The adaptation matters because Azure-hosted deployments don't support code execution, Agent Skills, programmatic tool calling, the Files API, or web tool versions later than `web_search_20250305` and `web_fetch_20250910`. Requests using those features return `400 Bad Request` by design. Those features remain unsupported on the deployment itself, so your own applications calling it still have to avoid them or use a deployment hosted on Anthropic.